Anthropic's binder-gauntlet back-tests page sets limits on what its computed descriptors can show. It states that there is no validated computational developability rule set for de novo miniproteins. De novo designs look clean on chemical liabilities and charge balance partly by construction; the page calls that real but says it does not amount to "more developable than anakinra", a marketed protein in its reference panel. Solubility, expression, aggregation, stability and protease resistance are measured properties, for which descriptors flag risks and cannot clear them.